**`api_key`, `apiKey`, `ApiKey`, `option.WithAPIKey`: where the value goes**

`api_key` in Python, `apiKey` in TypeScript, PHP and Java, `ApiKey` in C#, `option.WithAPIKey` in Go and `api_key:` in Ruby are the API key options of the Anthropic SDK clients. In the SDK releases for Claude API version `2026-10-21`, each sends its value as `Authorization: Bearer <key>` rather than in `X-Api-Key`. The `ANTHROPIC_API_KEY` environment variable follows the same rule, as does Java's `anthropic.apiKey` system property. In Python, TypeScript, C#, Java, PHP and Ruby, `Authorization` is also the header that the auth token option (`auth_token`, `authToken` or `AuthToken`) already uses.